A lecturer chats with Claude about her slides on the office desktop, then opens her laptop at home and finds no trace of the exchange. She wonders whether reinstalling would bring it over, or wipe what she has.

Neither would happen. Claude for PowerPoint stores chat history locally in the browser using IndexedDB, and it is not synced across devices. Reinstalling the add-in or switching between Claude add-ins does not remove the history. To erase it, she can clear it from Settings at any time, but this removes only the browser copy, not the messages or attached files that Anthropic keeps. History missing on the same Windows machine may have another cause: after the September and October 2026 Microsoft 365 updates on Windows, some users were missing chat history and uploaded skills in the Claude add-in.